An operations director is drawing up a list of every point where staff must sign off on the assistant's work. She reaches the overnight report, notices items marked as proposed and awaiting approval, and wonders whether that counts as a sign-off point needing someone on call.

It does not. In Claude for Manufacturing, a gate is a place where a chain stops until the user gives a yes. The plugin's `approval-gates.md` file says Chain 3, the unattended overnight run, has no approval gate because it writes nothing. It also states, "Listing a proposal on a page is not a gate."

The proposals wait for a person to accept or reject them when they read the page, and the run does not block in the meantime. Her list can show no gate for Chain 3, against the four in Chain 1.